**We use CODEOWNERS today. How do I say "these owners must approve these paths" with Claude Approvals?**

There are two places to express ownership. On GitHub's side, a branch rule can require a Code Owner's review, based on CODEOWNERS.

On the Claude Approvals side, you name the owners in your policy, the repository file that determines who has to approve a pull request. Write a rule whose `paths` cover the owners' files, and use a people list in that rule's `seats`, the setting that states which approvals the rule asks for. The **Claude Approvals** check then reports those owners as the people who have to approve. It blocks a merge only where you make it a required check in GitHub.